**Decision guide: should your MCP server offer a prompt for this task?**

A Model Context Protocol (MCP) server can define prompts, which are ready-made, high-quality instruction templates that clients use in place of instructions written from scratch. The questions below help an author decide which tasks deserve one.

*Would a tested prompt beat what a user types unaided?* Users can ask Claude for most tasks directly, and a request such as "reformat the report.pdf in markdown" produces decent output. Define a prompt when you can do much better than that with specialized, thoroughly tested instructions that cover edge cases and apply best practices.

*Does the task belong to your server's domain?* Prompts work best when they are specialized for what the server does. Formatting, summarizing and analyzing documents suit a document management server. Generating reports or visualizations suits a data analysis server.

*Do you know something about the task that users may not?* Domain knowledge can be written into the prompt, so that everyone who runs it applies that expertise.

*Do users need dependable output on every run?* A server-defined prompt gives them reliable results each time.

*Will more than one client application need these instructions?* Several clients can share the same prompt from the server.

*Do you expect to refine the wording later?* Because the prompt lives in one place, a single update improves every client that uses it.